List Project Tag Keys is the beta Admin API request that returns a Claude Enterprise organization's active tag keys, the categories used in project tags, newest first. A response holds up to 20 unless you ask for more. It contains a `data` array and `next_page`. Each object has `type`, `id`, `key`, `allow_any_value`, `created_at` and `archived_at`.

```json
{
  "data": [
    {
      "type": "project_tag_key",
      "id": "tkey_011CApj74oBi3YEPAowfXi4W",
      "key": "cost_code",
      "allow_any_value": false,
      "created_at": "2026-11-06T18:02:00Z",
      "archived_at": null
    }
  ],
  "next_page": null
}
```